**Q: The base model now passes my skill-creator evals without my skill loaded. That means the skill is broken, doesn't it?**

Not according to Anthropic, which says a skill in that position isn't broken, just no longer necessary. Evals are tests that check Claude does what you expect for a given prompt. When the base model starts passing them without the skill loaded, that is a signal the skill's techniques may have been incorporated into the model's default behavior. Anthropic lists this, knowing when general model capabilities have outgrown a skill, as the second important use of evals for Agent Skills, after catching quality regressions. It applies mainly to capability uplift skills, the kind that help Claude do something the base model can't do or can't do consistently.